"The chat messages come through our own backend, so they're ours," reasons the developer of a coworking space's booking assistant. Members type the messages, and the backend forwards them to the agent.

In Claude Managed Agents (beta), what matters is who can write the text. Anything authored outside the team is untrusted input. Relayed end-user messages qualify, and so do MCP server results and custom tool results that carry outside text. They belong in the same category as webpages, search results, tickets, emails, uploads and repository files.

Such text can tell the agent to use a powerful tool that it holds. The powerful tools are `bash`, `write`, `edit`, `web_fetch`, `web_search`, MCP and custom tools that write or send data, and any tool that uses a credential. The developer should list the assistant's tools and credentials and check each one against what a member's message could ask for.